**The phone lost its connection after switching conversations**

Chloe, a freelance developer, follows her terminal Claude Code session from her phone using Remote Control. She had created a share link for that session to show a client some progress. When she ran `/resume` to pick up an older conversation, the phone connection dropped.

The disconnect was deliberate. Claude Code 2.1.325 (November 13, 2026) changed `/resume` and `/teleport` under Remote Control to disconnect first when the connected session has a share link. They also disconnect when Claude Code can't check whether a share link exists, so it can happen to someone who never made one.

To follow along on her phone again, Chloe runs this in the session:

```
/remote-control
```

That command connects Remote Control again.